Nadia runs information security at a regional logistics company. The operations team wants to put AI systems to work that act on their own across company tools, and her board has asked what security approach she will follow before anything goes live. She wants something written for large organizations and aimed at this kind of software specifically.

One document that fits her question is "Zero Trust for AI Agents," a guide published on claude.com. It describes itself as "A security framework for deploying autonomous AI agents in the enterprise," which matches her situation: autonomous agents, a business setting, and security as the central concern.

Nadia can read it at https://claude.com/resources/guides/zero-trust-for-ai-agents. The page lists it as a 69 min read, so she sets aside a little over an hour for it before her next board meeting.